Literal instruction following in Claude Opus 4.8 means that the model does what the prompt explicitly says without inferring further requests. The upside is precision and less thrash. Claude Opus 4.8 generally performs better for API use cases with carefully tuned prompts, for structured extraction, and for pipelines in which you want predictable behavior.